# Review comments on a Claude apps gateway rollout plan

The plan under review deploys the Claude apps gateway, the self-hosted service that relays Claude Code requests to model providers (upstreams). Each quoted line is followed by the reviewer's comment.

> Install from the Helm chart onto our Windows servers.

Both parts need to change. No Helm chart exists for the gateway, which runs as a standard stateless Deployment, and Windows server is unsupported. Deploy on Linux, with Kubernetes or Cloud Run for production. macOS is acceptable for local development only.

> Turn on the 1-hour cache TTL for everyone.

Confirm upstream support first. Standard prompt caching already works, since the gateway forwards `cache_control` breakpoints to all upstreams and the CLI defaults to the 5-minute TTL. The 1-hour TTL is requested through a policy, and a request fails when an upstream rejects it. Set it only if the upstreams offer it for every model this gateway serves.

> Add `CLAUDE_CODE_ENABLE_AUTO_MODE=1` to the managed policy `env` block.

That variable was required on gateway sessions before Claude Code v2.1.207. With newer clients, check instead that the model supports auto mode and whether it needs a particular Claude Code version on the developer machine. The gateway forwards what the upstream needs for server-side checks of auto mode actions.

> Onboarding step: run `claude import`.

Remove this step. `claude import` and `/import` need feature-flag fetching, which the CLI skips on gateway sessions.

> Admins will edit upstreams in the admin UI.

The UI handles per-user and per-group spend limits only, for members of `admin.admin_groups` using Claude Desktop 4.23118.0 or later connected to the gateway. Other configuration lives in `gateway.yaml`, so schedule a redeploy for upstream changes.